**Questions and answers on the models behind Runway Agent**

Runway Agent, Runway's creative agent, depends on two kinds of models. Claude is the reasoning layer that plans and directs a piece, and media models generate the video, images and audio. These answers draw on Anthropic's Runway case study.

**What happened when Claude Sonnet 5.5 became the default reasoning layer?**
Over the following four weeks, the same cohort of users ran about 23% more Agent tasks per week. Running the agent also became cheaper.

**Why did the number of tasks go up?**
The case study attributes the rise to satisfaction. Users were happy with what the agent produced, so they gave it more work.

**Does Runway expect better media models to help the agent?**
Yes. Runway expects every advance in media models to improve Runway Agent, and it counts the models it builds itself among them.

**What would faster media models change?**
Runway expects the agent to act more like a live collaborator. A shot would be created in seconds, so a user could test an idea and redirect immediately.

**What would more consistent media models change?**
As models keep the same character, product or style in every shot, Runway expects the agent to be able to handle bigger work.

**How does Runway describe the effect on creative teams so far?**
Runway's Chief Product Officer, Anthony Maggio, said: "Teams are saying yes to the even more ambitious ideas, the ones that used to die in the planning meeting because nobody had the time or budget to make them."